Meetings with dozens of Anthropic's top Claude Code users, together with exposure to a wide range of design patterns for analytics agents, gave a group of authors a set of best practices for other data teams using LLMs. Josh Cherry, Clement Peng, Johanne Jiao, Justin Leder and Chen Chang wrote those practices up in a Claude Code article. Anthropic published it on June 3, 2026, under the title "How Anthropic enables self-service data analytics with Claude".